**Q: We're building an agent product too, and I'm curious how others judge success. What does Runway actually watch to tell whether people depend on Runway Agent?**

The number Runway cares about most is how much of their work people trust Runway Agent with over time. Runway Agent is its Claude-powered creative agent, and Anthropic's case study describes a typical pattern of adoption. New users first try it on something small, such as a single shot or a quick idea. Runway sees evidence of real reliance when those users come back with bigger, more important projects, such as full ads, multi-shot films and campaign variations. The signal is growth in the size and importance of what people hand over.